Amara, an engineer at a sports-analysis startup, needs a program with no screen that joins live video sessions on a server and captures the raw audio and video. Her teammates also plan browser and phone versions, and she wants to know what each can run on.

The Custom Video guide in the partner-built Zoom plugin, in Anthropic's knowledge-work-plugins GitHub repository, lists five Zoom Video SDK platform options. Web serves browser-based custom video. Linux serves headless bots and raw media capture/injection, which matches Amara's program. iOS covers custom video on iPhone/iPad, Android covers custom video on Android, and Desktop covers custom desktop video apps.

Only two of the five have a linked guide: Web points to `video-sdk/SKILL.md` and Linux points to `video-sdk/linux/linux.md`. The iOS, Android and Desktop entries link to nothing, so her phone-app teammates get no platform guide from that list.